“Admin access needed” is cleared in Claude Platform's Verification Portal by checking your organization first and your role second. Confirm that you're signed in to the organization you intend to link the cloud account from, and open the portal in the right one if you aren't. When the organization is correct and your role can link accounts, click **Try again**. When it can't, ask a person who has such a role to do the linking.